Samuel manages a mathematics research group with four Premium seats. After switching the group's annually billed Claude Team plan to the scientists' discount partway through the year, he set himself a monthly calendar reminder to request that the leftover prepaid balance be put toward each new bill.

He can delete that reminder. With the Claude Team plan for scientists, the credit created from the unused portion of a prepaid annual Team term sits on the workspace's billing account and is applied automatically to future monthly invoices. His Premium seats bill at $15 per user per month, and each monthly invoice draws on the credit without any request from him, continuing until the credit is used up. It remains an account credit the whole time and is not refunded to the original payment method.